Ngozi wraps her company's AWS Step Functions workflows in an MCP server. Step Functions names every execution itself, yet status questions from clients arrive with names she never issued, and she wonders how to connect the two.

She has met the main trade-off of client-generated task IDs in the Model Context Protocol proposal SEP-1686 (Tasks, created 2025-10-20). Clients choose the task ID, the identifier used to query a task's state and results. A server wrapping a workflow system that has its own identifiers therefore generally maintains a mapping between the two. Her server might receive the task ID `"client-abc-123"` and track that it corresponds to execution ARN `"arn:aws:states:...:exec-xyz"`.

SEP-1686 records the experimental tasks feature shipped in the `2025-11-25` specification. The draft specification moves tasks out of the core protocol into the `io.modelcontextprotocol/tasks` extension (SEP-2663).